**Q: When Claude fetches a page, can the site on the other end keep a record of it?**

It might. Website publishers can retain request data, such as fetched URLs and request metadata, according to their own policies. That remains true even though the Claude API's web fetch tool is eligible for Zero Data Retention (ZDR).

The eligibility has its own conditions. Restrictions apply to Covered Models, and `web_fetch_20260209` and later versions are not eligible for Legacy ZDR or EFS ZDR by default because they use dynamic filtering, where Claude runs code to filter content before it reaches the context window. Setting `"allowed_callers": ["direct"]` on the tool turns that filtering off. As for the fetched web content itself, it is returned to you in the API response.